**Q: Our proxy strips the `Content-Type` header from Amazon Bedrock responses but doesn't touch the body. Will Claude Code refuse the stream?**

It won't. When the header is missing or blank, Claude Code treats the body as Amazon Bedrock's own binary event stream and decodes it that way. Since your proxy leaves the body unmodified, responses keep streaming.

Rejection happens in a different case, when the gateway rewrites `Content-Type` to another value such as `text/event-stream`. There is also a catch if a header-dropping proxy converts the body to server-sent events: Claude Code then can't decode it and uses a slower non-streaming path. The correct setup is still to forward `Content-Type: application/vnd.amazon.eventstream` as Bedrock sent it.